**Q: Three custom tools: a 2-second lookup, a 6-minute build, and a job on another system that runs for minutes. Which ones deserve async treatment on the Claude Messages API?**

The build and the remote job. Async tools, where you answer a call at once with a `tool_result` that has `status: "running"` and deliver the real result later, are meant for custom tools that take minutes. Test runs, builds and jobs on other systems are the typical cases.

Give the 2-second lookup an ordinary result. A result that you send later usually costs another request and another response, so for a tool that returns in seconds the ordinary path is simpler. The choice is made when you answer a call, and nothing in the tool's definition changes.